**Pilot plan: trying async tools on one multi-agent service**

*Background.* A team runs a release agent on Claude Managed Agents (beta). The agent lists two predefined agents, one for subagents and one for workflows. The team wants to try async tools, the session setting that lets an agent respond to messages while its tool calls are still running.

*Week 1: confirm eligibility.* The setting applies to the primary thread, to subagents and to the threads of workflow runs. Three models therefore need checking for async tools support: the release agent's and those of both predefined agents. The team also confirms that it has an agent environment and upgrades to the latest SDK or CLI version.

*Week 2: settle what can't be undone.* `async_tools` is set when a session is created and can't be changed afterward, so the pilot uses new sessions. The feature can add runtime and token costs. To limit them, each pilot session gets a session budget in its create request, since there is no adding one later. Budget amounts are in cents: a $5 limit is "500".

*Week 3: run the check.* A tester asks for a deploy, which produces an `agent.custom_tool_use` event for the `deploy` tool. While that call is open, the tester sends a `user.message` requesting a release note draft. In one valid sequence, the draft appears as an `agent.message` first, the client then sends `user.custom_tool_result`, the agent reports the deploy's outcome, and `session.status_idle` arrives with `end_turn`.

*Reading the outcome.* Other sequences are correct too. A run in which the draft follows the call's result is not a failed run, and no client code written during the pilot may assume that the response comes first.